**Why does my federated token get a 403 on some Claude API endpoints?**

*The Workload Identity Federation exchange succeeds and Messages calls work, but Files requests come back HTTP 403.*

Check the `oauth_scope` on your federation rule. That setting decides which Claude API endpoints the minted access token may call, and a request to an endpoint outside the scope returns HTTP 403. Five scopes exist:

- `workspace:developer`
- `workspace:inference`
- `workspace:manage_tunnels`
- `org:admin`
- `flagged_messages:read`

Your symptoms match `workspace:inference`, which covers Messages but not Files. Files access comes with `workspace:developer`. To confirm what you were granted, read the `scope` field in the response from `POST /v1/oauth/token`, which reports the scope of the matched rule.